Success criteria and source verification are two prompting techniques for research with Claude's latest models (current models include Claude 4.6 and later and Claude Haiku 4.5). Providing success criteria means defining what a successful answer to the research question looks like. Encouraging source verification means asking Claude to confirm information across multiple sources. These models can find and synthesize information from several sources effectively, and Anthropic recommends both techniques for optimal research results.